# Worked Example: One HVAC Design, Several Placements

An HVAC business uses the social-content-engine skill from Anthropic's Small Business plugin and has approved a 1080×1080 square feed post about summer tune-ups. In the skill's calendar, which has one row per post, that design has this row:

| Date | Channel | Path | Theme | Asset type | Angle | Status |
|---|---|---|---|---|---|---|
| Jul 8 | Instagram feed | Canva (social) | Summer tune-ups | Square post | "before the first 95-degree day" | draft |

The Path column decides whether a row ever touches Canva. The Facebook version for the same date carries the Path `Repurpose of Jul 8 IG`, a tag pointing to its source asset so nobody regenerates the design. An email row would be tagged `Text-only` before the calendar is presented.

For each extra placement, Claude is told to resize the approved asset instead of generating a fresh one. The skill gives two reasons: resizing uses a fraction of the quota, and the campaign stays visually consistent. Its repurposing matrix sets the outputs:

- **Story or Reels cover, 1080×1920:** a shorter, one-line caption with a sticker prompt added.
- **Facebook feed, 1200×630:** the same message, with hashtags dropped to 2.
- **LinkedIn, 1200×627:** reframed to the business outcome, without hashtags.
- **Newsletter block, 600×400:** a section header with no call to action (CTA) of its own.

Had the original been a carousel, slide 1 could run as a 1080×1080 standalone feed post, provided it was self-contained and assumed nothing from slides 2 and later.

In all versions the photo, brand treatment and core claim stay, while caption length, hashtag count and register change. The skill calls LinkedIn copy that reads like an Instagram caption the tell of a pasted post.